**Which names in `lib/tools/mcp.py` start with an underscore?**

A helper, constant or TypeVar defined at the top level of a module that users import from should begin with `_` unless it belongs to the public API. Public API names carry no underscore and appear in the module's `__all__` list. Names brought in by an import are left as they are spelled. `lib/tools/mcp.py` is the example given for this rule, which comes from the "Underscore prefixes" guidance in the CLAUDE.md file of anthropics/anthropic-sdk-python, the repository of Anthropic's Python SDK.